**Q: My team is split between PowerPoint, Google Slides and Keynote. If I make a deck with the Brightdeck plugin in Claude, it only works in PowerPoint, right?**

No. Brightdeck's listing in the Claude marketplace says that its presentations export to native PowerPoint format (.pptx) and are fully compatible with PowerPoint, Google Slides and Keynote, which covers all three of your team's tools. The process it describes is simple: you describe the deck you need, and Brightdeck generates a designed presentation for you. According to the listing, that generated presentation comes with tables, charts and illustrations.